A Ruby developer whose `Gemfile` already supports calling Claude on Amazon Bedrock still needs one more line before running Anthropic's model-listing example. The base setup consists of the `anthropic` gem at `~> 1.0` and `aws-sdk-bedrockruntime`, and neither of those is AWS's Bedrock client, which the example requires. The gem to add has the shorter name, `aws-sdk-bedrock`:

```ruby
# Gemfile
gem "anthropic", "~> 1.0"
gem "aws-sdk-bedrockruntime"
gem "aws-sdk-bedrock"
```